A developer making a morning-briefing app wants Claude to answer questions such as today's weather in New York. His first plan is to scrape pages himself and paste the text into every prompt.

The web search tool in the Messages API replaces that scraper. He passes the tool in the request's `tools` array, Claude decides when to search, the API runs the searches, and the final response cites its sources. With the Python SDK and `claude-opus-5-6`:

```python
client = anthropic.Anthropic()

response = client.messages.create(
    model="claude-opus-5-6",
    max_tokens=4096,
    messages=[{"role": "user", "content": "What's the weather in NYC?"}],
    tools=[{"type": "web_search_20250305", "name": "web_search", "max_uses": 5}],
)
print(response)
```

Here `web_search_20250305` is the basic version of the tool, and the optional `max_uses` value caps the turn at five searches.